An app's rank in an app store is the subject named by the tool get-app-app-store-rank, while engagement, installs and penetration are named by get-app-engagement-installs-penetration. This pair makes up the mobile app tools of the Similarweb plugin in the Claude marketplace, whose listing says that it can be used to research any website or app with Similarweb's market intelligence data.